**Planning a build agent on Amazon Bedrock with Claude Opus 5.6 and async tools. Any catch?**

Yes: Claude Opus 5.6 isn't among the models that support async tools on Amazon Bedrock. Claude Fable 5.2, Claude Mythos 5.2 and Claude Sonnet 5.6 are absent as well. Async tools, the Messages API feature for keeping a slow tool call open while Claude continues, are available there on ten models: Claude Fable 5.1, Claude Fable 5, Claude Mythos 5.1, Claude Mythos 5, Claude Opus 5.5, Claude Opus 5, Claude Opus 4.8, Claude Sonnet 5.5, Claude Sonnet 5 and Claude Haiku 5.5.

Amazon Bedrock (bedrock-runtime) has a separate list that does include Claude Opus 5.6, through InvokeModel only and outside AWS GovCloud.